**`iosSimulatorEnabled`**

`iosSimulatorEnabled` ("Allow the iOS Simulator") is a boolean managed-configuration key in Claude Desktop on 3P (third-party), available since version 19.9903.0. It shows the iOS Simulator in Code, the surface where Claude writes and runs code, on macOS 15 or later with Xcode. Claude's simulator tools build and run apps outside Code's sandbox. Screenshots and app debugging data go to your model provider.